`DELETE /v1/compliance/apps/chats/{claude_chat_id}` is the Delete chat endpoint in the compliance part of the Claude API. Calling it removes the chat named in the path permanently, and the messages and files associated with that chat are deleted along with it. The operation is destructive: once the endpoint has deleted a chat, there is no way to undo the deletion.